Rosalind volunteers at a library, teaching a weekly class on AI tools for beginners. A student tells the group that once you adjust your settings in Claude, nothing you type can ever be used for anything, and Rosalind wants to give an accurate answer.

The claim leaves out an exception. For consumer accounts (Claude Free, Pro, Max, or Claude Code used with those accounts), Anthropic has safety classifiers that can flag conversations. A flagged conversation may still be used to improve Anthropic's internal trust and safety models, detect harmful content, enforce its policies, or advance its safety research. Rosalind can tell her class that users do control their model improvement settings and can change them at any time, and that incognito chats are not used to improve Claude, while making clear that flagged conversations may still serve these safety purposes.